**Paying twice to describe tools on the Claude API**

Input tokens are wasted when a Claude API request describes the same tools in two places. The schemas passed in `tools` are rendered into the request on their own, so the model receives those definitions without any help from the system prompt. If the system prompt also walks through them in prose, the prefix grows and gains nothing new. These duplicated passages are called tool recaps, and the cost-saving fix is to remove them from the system prompt and leave the schemas to do the describing.